**Telling guessing apart from real category distinctions**

Whether a ticket classifier separates categories or merely guesses can be judged from where its predictions land. Counts spread over every category without a meaningful pattern are the mark of random choice, as the baseline in the Claude Cookbook guide "Classification with Claude" (May 19, 2024) shows. Counts concentrated in the cells where the predicted label matches the true label are what a structured approach should produce. Those matching cells, which contain the correct predictions, form the diagonal of the confusion matrix.